**Band versus floor in the first `hillclimb` result**

The 2-point band and the 43-of-57 floor gave different verdicts on the outcome of Anthropic's first tau2-bench retail search with `hillclimb`, the Claude API skill's configuration search. The band was the accuracy tolerance set beforehand; the floor was its rounded-up version used for keep decisions. The final setup, Claude Sonnet 5 at `low` effort with one prompt edit, cost 61% less than Claude Opus 5 at default effort and scored 74.3% on three fresh runs. It cleared the band by 0.14 of a task and missed the floor.